To compare variants of an agent design, `scripts/compare.py` and `/claude-api hillclimb` need results in a shared layout. Each variant gets a `results.jsonl` file holding one JSON row for every task and rep, stored at `.claude/hillclimb/<flow>/<variant>/results.jsonl`. The `<flow>` part is a short name of your choosing for the eval, and its folder is what `compare.py` calls the flow dir. Anthropic's single-agent-loop-kit requires this layout of its eval runner in the Baseline step, and `/claude-api build-eval` writes it.